**Q: Bearer token for an MCP server in Claude Tag: do I paste "Bearer" and the token together in one box?**

No, the fixed-header form in Claude Tag splits them. Enter `Authorization` as the header name, `Bearer` as the prefix, and only the token itself in the last field, then click **Connect**. These fields are under **Fixed headers** when you connect an MCP server without a sign-in. If Claude detects that the server needs no sign-in, the tab is named **No sign-in** and the header goes under **Additional headers (optional)**. Take the token from an account made for Claude, and replace the value yourself if it expires.